`PreSkillShellCommand` hooks in Claude Code (v2.1.332 or later) can explain why they blocked a shell command that runs while a skill loads, and the place for the reason depends on the blocking method. With exit code 2, write it to stderr. With `permissionDecision`, put it in `permissionDecisionReason`. With top-level `decision`, put it in `reason`.

```bash
echo "Destructive command blocked by hook" >&2
exit 2
```

While Remote Control is connected, the block still takes effect, but the reason is hidden from you and from Claude. It can be found in the debug log.